An MCP server could present an agent token to an authorization server as if it were a grant, if a rollback of self-hosted Claude Managed Agents leaves the wrong values configured. The risk concerns deployments using workload authorization grants, which are in beta. To avoid it, take two values for every authorization server, the issuer URL and the token endpoint, and keep both out of the old release's `agent_identity.direct.audiences`.